**I'm mocking a Safety Cases API message read for unit tests. What shape should the fixture have?**

Build an object whose `type` is `compliance_review_item`. The Safety Cases API is a beta part of the Compliance API, and a read of a flagged message returns these fields:

* Identifiers: `item_id`, `organization_id`, `workspace_id`, and `user_profile_id`
* Times: `created_at` and `content_expires_at`
* `actor`, the sender that Anthropic recorded
* `read_reason`, for example `{"type": "safeguards_review"}`
* `details`, which holds `type`, `message_id`, `model`, `content`, and `content_unavailable_reason`

Add fixtures with types your code has never seen. Anthropic can add other `actor`, `read_reason`, and `content_unavailable_reason` types, and your parser should accept the unknown ones instead of rejecting the message.